**OpenTelemetry, data residency and refusal features on Google Cloud**

OpenTelemetry is supported on Claude Models on Google Cloud (Anthropic managed) in two forms, API tracing and SDK tracing. This offering, the Claude API run by Anthropic and reached from a Google Cloud project, also supports data residency, SDK middleware, streaming refusals and classifier refusals. The options under classifier refusals are in beta: client-side fallback, server-side fallback and fallback credit. Enterprise Frontier Safeguards is beta too, including Enterprise Frontier Safeguards for customer traffic and the Safety Cases API.